**Q: I always took `Error: Workspace not trusted` to be a Remote Control error. Now I've hit it in Claude Code without touching Remote Control. How?**

That message isn't exclusive to Remote Control. Claude Code can print `Error: Workspace not trusted` in two situations: when you start Remote Control, and when you run `claude ultrareview`. If you were launching Ultrareview with that command, you've found the second case.

The text is identical in both, so the message alone won't tell you which feature raised it. The command you had just run will. Both occurrences are classed as command-line errors in Claude Code. A different Ultrareview message, `Ultrareview could not launch`, gives its own reason after a colon.